The claude-api skill's `/claude-api latency-optimize` workflow keeps its edits to a Claude API application separable. Changes are made one at a time, or each is kept as its own patch, so that any single one can be reverted alone. Settings that are only being measured stay in a test runner or behind a flag. Making an edit does not establish that it helps: it keeps the status of a proposal until it has been measured.